**My `create_invoice` tool has nested objects, several optional fields and picky formats. Beyond rewriting the description again, can I show Claude what a correct call looks like?**

Yes. A Claude API tool definition accepts an optional field called `input_examples`, where you supply concrete, valid inputs for the tool. They show Claude how to use the tool more effectively.

Your case is the kind the field is particularly useful for: complex tools with nested objects, optional parameters, or format-sensitive inputs. Keep working on the description as well, since clear descriptions matter most. Each example has to be valid against the tool's `input_schema` (the JSON Schema for its parameters), and each one adds input tokens. The field works on user-defined tools like yours and on some Anthropic-schema client tools.